The founder of an online cooking school must choose between two Zoom developer kits. He cares about his brand appearing everywhere, but he also wants to know what he gives up.

The `build-zoom-video-sdk-app` skill, in the partner-built Zoom plugin of Anthropic's knowledge-work-plugins repository, compares them on four points. The Meeting SDK provides Zoom meetings, with either the default Zoom UI or a custom UI, limited branding customization, and full Zoom features. The Video SDK provides video sessions, with a fully custom UI that the developer builds, full branding control, and core video features.

For the founder, the trade is direct. The Video SDK gives him complete control of branding, while his team builds the interface and works with core video features. The Meeting SDK offers the full Zoom feature set and a default interface, with only limited branding changes.